A session in Claude Managed Agents (beta) can sit paused because of a tool that nobody serves. This happens when the agent declares the tool, yet neither a worker nor a client handles it; self-hosted sandbox workers leave unregistered tools unanswered. Nothing moves until a result is posted by some party. The stop reason reported for this state is `requires_action`.